**Glossary: six terms that describe a Claude Managed Agents session**

A session is a stateful interaction with a pre-created agent, and it produces a stream of events. The entries below cover terms that appear while one runs and after it ends.

**Active seconds.** Two fields share this name and measure different things. `usage.active_seconds` is the time during which one or more threads were running, and overlap between concurrent threads counts once. `stats.active_seconds` is a sum of per-thread time. Two threads that run side by side for the same 30 seconds contribute 30 to the first figure and 60 to the second.

**Archive.** The operation that makes a session read-only. It is not reversible. From a shell it is `ant beta:sessions archive --session-id "$SID"`, and the session object carries a nullable ISO 8601 timestamp named `archived_at`.

**Context compaction.** A built-in feature. As the session approaches maximum context, the API condenses its history automatically so that the interaction can continue.

**Extended thinking.** Also built in, and on by default. It shows up in the stream as `agent.thinking` events, which signal that thinking is progressing. These events contain no thinking content, so they suit a progress indicator and give you no reasoning text to display.

**Prompt caching.** The third built-in feature. Repeated historical tokens are cached, which lowers both processing time and cost. The price of a cache read differs by model.

**Usage.** The cumulative `usage` object on the session. Besides `usage.active_seconds`, it holds token counts and `server_tool_use`, which counts web search and web fetch requests.